A participant in Anthropic's Agent Battle workshop who wants to change how the cloud-run agent plays Minecraft has one place to work. The README for the workshop, found under `agent-battle/` in the `anthropics/cwc-workshops` repository, describes a single configuration block as the participant's whole interface:

```python
AGENT = dict(...)
```

The iteration loop consists of opening this block, writing `system` (the agent's system prompt), running again and repeating. The block lives in `my_agent.py`.